# Code review: a Python summary of the Claude Code Usage Report

This Python function summarizes one parsed response from the Claude API's beta endpoint `GET /v1/organizations/usage_report/claude_code`, which reports daily Claude Code usage.

```python
def summarize(report):
    for record in report["data"]:
        dollars = record["model_breakdown"][0]["estimated_cost"]["amount"]
        added = record["core_metrics"]["added"]
        print(dollars, added)
```

**Only the first model is counted.** `model_breakdown` holds a separate entry for each model. One user's record for a day can contain both `claude-opus-5-5` and `claude-sonnet-5-5`, and index `[0]` drops the second.

**The variable `dollars` holds cents.** The `amount` is in minor currency units. For USD, 186 means $1.86 and 42 means $0.42.

**The path to `added` is wrong.** Line counts sit one level deeper, under `lines_of_code`. The `core_metrics` object looks like this:

```json
{"commits_by_claude_code": 8, "lines_of_code": {"added": 342, "removed": 128}, "num_sessions": 15, "pull_requests_by_claude_code": 2}
```

**Later pages are ignored.** A response with `"has_more": true` is incomplete. Its `next_page` value, an opaque cursor such as `"page_MjAyNS0wNS0xNFQwMDowMDowMFo="`, goes into the `page` query parameter of the following request.

The revision fixes the three reading errors and returns the cursor to its caller:

```python
def summarize(report):
    for record in report["data"]:
        cents = sum(
            entry["estimated_cost"]["amount"]
            for entry in record["model_breakdown"]
            if entry["estimated_cost"]["currency"] == "USD"
        )
        added = record["core_metrics"]["lines_of_code"]["added"]
        print(cents / 100, added)
    return report["next_page"] if report["has_more"] else None
```

For a record with amounts of 186 and 42 and the metrics above, it prints `2.28 342`.